Four actions arrive in one turn for a permit-filing assistant used by a roofing contractor: open the city portal, click a button, type an address, take a screenshot. The click fails because the button is gone. What should the application send back?

With Claude's browser use tool (`browser_toolset_20260801`) handled manually, execution stops at the failure. The first call gets its normal `tool_result`. The failed click gets `is_error: true` and a description of what went wrong. The typing and the screenshot are not run, yet each is still answered with `is_error: true` and this exact text:

```
Not executed: an earlier action in this turn failed.
```

All four results echo `"toolset_name": "browser"`; an unanswered call gets the next request rejected. Supported models are Claude Opus 4.8 and later, Sonnet 5 and later, Haiku 5.5, and Fable and Mythos. Managed Agents lacks the tool.